**Q: A check for Claude's marks came back empty. Can I call the content human-made?**

No. The absence of a detected Claude mark (a text watermark or a C2PA Content Credential on a file) doesn't mean the content wasn't AI-generated or processed by Claude. For example, anything a Claude model generated before marking was supported for that model may carry no detectable mark.

Other causes include heavy editing, paraphrasing, translation, or mixing into other writing; a passage too short for a reliable signal; file metadata stripped by conversion, re-saving, or screenshots; and a platform, feature, or file type that didn't support that marking type. Claude Opus 4.6, Opus 4.5, Opus 3, Sonnet 4.6, Sonnet 4.5, and Haiku 4.5 may also lack a reliable text watermark with non-default temperature, top_p, or top_k.